`ANTHROPIC_AUTH_TOKEN` is the environment variable that passes an access token to the SDK or the `ant` CLI when calling Claude Platform's Usage and Cost Analytics API (beta). Unset `ANTHROPIC_API_KEY` at the same time, because both tools use the key when the two variables are set. A direct HTTP request sends the token in an `authorization: Bearer` header, which replaces the `x-api-key` header.